An open-source maintainer has a house format for summarizing pull requests and wants it stored in the repository as a reusable piece that Claude agents can reference. He tries to write it as a single YAML file, as he did for his other resources.

That piece is a skill, and `ant apply` (`ant` CLI 1.30.0 or later) handles skills differently from other Claude API resources. A skill is a directory with a `SKILL.md` file at its root, by convention placed under `skills/`. The command uploads the directory as one bundle. His `skills/pr-summary/SKILL.md` reads:

```markdown
---
name: pr-summary
description: Summarize a pull request's changes and risks in the team's review format.
---

# PR summary

List what changed, why, and anything a reviewer should look at closely, in three short sections.
```

An agent file in `agents/` then lists the directory path `../skills/pr-summary` under `skills`.